While writing an incident runbook for a warranty-claim sorting service, an engineer reaches an awkward scenario. All 250 appliance retailers send their Claude requests under one common identity. If that identity were penalized, how many retailers would feel it?

All 250 would. The service is a non-promptable offering that provides Enterprise Frontier Safeguards (EFS) to its end customers, the retailers. On Claude Platform, one user profile marked as non-promptable can cover such an offering's end customers, and a restriction or ban on a shared user profile affects every end customer it covers.

The runbook should therefore list every covered retailer as affected. End customers who store their own safety data and review their own Safety Cases aren't under the shared profile: they must be eligible, and each has a separate user profile of its own.